One baseline score describes a Claude app at a single moment. Whether the next prompt rewrite helped, how the next model does, or how the app handles next quarter's traffic can be measured only by running the eval again, so its usefulness depends on being rerunnable. For that reason `/claude-api build-eval` does not stop at the report. It finishes with a step called "Make it durable", in which the user decides whether the eval goes into the repo.